**How a client follows one turn of the hosted research agent**

A client reading the response from `POST /sessions/{session_id}/messages` in the "Hosting your agent" cookbook sees a turn unfold in order. The Python Claude Agent SDK's system `init` message opens it. The agent's thinking, tool calls like `WebSearch` and text come next as assistant messages, and a result message wraps up the turn. The server labels each of these `event: message` and puts the JSON in `data:`. The end of the stream is marked separately, by an event with nothing in its data field:

```text
event: done
data:
```